When spend on a channel goes up and the cost of each lead goes up with it, the channel is saturating, and adding money will not solve the problem. Advising a bigger budget in that situation is identified as the most frequent route to bad advice in a pulse report. This caution is given in `thresholds.md`, the reference file of the growth-pulse skill in Anthropic's small-business plugin (repository anthropics/knowledge-work-plugins).